**Q: If I have a duplicate of my SSH key named something like `id_rsa copy`, I believe `/ultrareview` leaves it out of the upload too. True?**

True as of Claude Code 2.1.280. That release improved what the `/ultrareview` command uploads, so that renamed copies of key files also stay on your machine. Anthropic's changelog gives two examples of such names, `id_rsa copy` and `kubeconfig (1).yaml`, and the first matches your file exactly. The improvement extended the handling of key files to copies with altered names, so check that you are on 2.1.280 or later if you're relying on it.